**Should my database schema allow several categories per ticket if I adopt Anthropic's example routing prompt for Claude? I assumed it tags everything that applies.**

A single field fits that prompt, because it is single-label. After listing the valid intents (the category labels), it tells Claude:

```
A request may have ONLY ONE applicable intent. Only include the intent that is most applicable to the request.
```

Suppose a customer complains about a rude phone call and then asks to swap a jacket for another size. Both `Support, Feedback, Complaint` and `Refund/Exchange` seem relevant, but Claude is instructed to pick whichever applies most and return just that one in the `<intent>` tags, after its one-sentence `<summary>`.